**Product spec: Edit agent, Archive and Delete buttons in a session console**

*Scope.* The console manages Claude Managed Agents sessions (beta) whose agents may start dynamic workflow runs, meaning multi-threaded jobs that stay open until a `workflow_run.status_ended` event.

*Enabling rule.* All three buttons stay disabled while any run is open. Session status alone can't drive this. A session whose open runs are all idle, at the budget (`budget_reached`) or after an interrupt, can report `idle` while those runs remain open. Archive and Delete also require the session to be `idle`.

*Why each button is gated.*
- **Edit agent** calls `sessions.update()` on the session's `agent`. With an open run, paused or not, it returns 400 with `workflow_run_open`.
- **Archive** and **Delete** are less predictable. The server might refuse with a 400 regardless of session status (`error.details.error_code` can be `"workflow_run_open"`), or it might accept and end the run. Neither may be sent while the run's work is still wanted.

*Unlocking.* Offer two paths: "Stop runs", which sends a `user.message` asking the agent to stop its runs, and "Wait", which watches for every run's `workflow_run.status_ended`. Warn on "Wait" that a paused run might not end by itself. The existing Interrupt button unlocks nothing, as an interrupt ends no run and leaves the `workflow_run_open` error in place.

*If a request is accepted with a run still open.* After an archive, each open run ends with `result.type: "stopped"`. The stream doesn't deliver its `workflow_run.status_ended` or an open phase's `phase_ended`, so the console lists the session's events to fill in the history. After a delete, no `workflow_run` event reports the end, so the console shouldn't wait for one.